# Glossary of workload authorization grant terms

These terms belong to workload authorization grants (WAG), a beta feature of Claude Managed Agents that lets an agent call an MCP server under its own identity.

**Grant.** A short-lived JWT, signed by Anthropic, that identifies the agent and your organization.

**Access token.** What the MCP server's authorization server returns in exchange for a grant. Anthropic asks for one the first time a call needs it, and asks again when the token is close to expiring or the server answers with a 401.

**Token sharing.** Every agent holds a separate access token per credential. All sessions of a single agent that use that credential share it. An inline agent or an outcome evaluation uses the token of the session's agent.

**Issuer.** A URL identifying your organization. It stays the same across all of your accounts.

**`aud_tenant`.** Short for "audience tenant". The audience is the authorization server receiving the grant, and the tenant is your account there. Since one authorization server often serves many accounts and the issuer can't tell yours apart, this field lets the server issue the token for the right one.

**Matching credential.** Another credential for the same MCP server. A `wag` credential follows the ordinary rules for MCP credentials, both for duplicates within one vault and for matches across several vaults.

**Identity provider.** A system you can use to control which agents get access. This option is in beta, and you get integration details by naming your provider when you request access to WAG.